**Q: I never remember slash commands, honestly. With the Aikido Security plugin installed, I can just tell Claude in plain English to check my code, right?**

That's right. The Aikido Security plugin for Claude Code offers the `/aikido:scan` command, which scans modified or new files, applies fixes and re-scans, but you can also ask Claude in natural language. Two example requests are "scan my code for security vulnerabilities" and "check for exposed secrets in the files I changed." One slash command does come first: after installing the plugin, you run `/aikido:setup your-api-key` to configure your Aikido API key.